**Q: We have an MCP server built on `@modelcontextprotocol/sdk`. I heard there's a command that moves a project to the newer SDK. True?**

Yes. The mcp-builder skill in Anthropic's anthropics/skills repository gives this command for migrating a project from v1 to v2 of the MCP (Model Context Protocol) TypeScript SDK:

```
npx @modelcontextprotocol/codemod@latest v1-to-v2 .
```

The trailing dot is part of the command. Your package, `@modelcontextprotocol/sdk`, is v1, which the skill says receives bug and security fixes only. The migration target is v2, `@modelcontextprotocol/server`, which the skill describes as the current stable release. The skill offers migration as the alternative to staying on v1 in a project whose `package.json` already depends on the older package.